**How workload authorization grants work in self-hosted Claude Managed Agents**

A self-hosted Claude Managed Agents deployment reaches a protected MCP server through a token exchange. The deployment signs a workload authorization grant, presents it to an OAuth authorization server, and receives an access token for the MCP server in return. Two parties need setup before this works: the authorization server, which accepts grants and issues tokens, and the MCP server, which accepts the tokens.

The grant is a JSON Web Token (JWT). It travels under the JWT bearer grant type defined in RFC 7523, together with two request parameters: `resource`, which names the MCP server, and `scope`. The grant's `typ` header is `oauth-wag+jwt`, following the Workload Authorization Grant draft specification.

The deployment's users create agents, and they choose the MCP server, the scope, and the tenant (`aud_tenant`). For that reason the authorization server makes every check on each request. One group of checks concerns the JWT itself. Its signature must be `RS256`, `ES256`, `ES384`, or `ES512` under the key set that the server trusts for the `iss` claim. The `typ` header must be `oauth-wag+jwt`, the `aud` claim must hold the authorization server's issuer URL, the time in `exp` must not have passed, and the `jti` must be new. Further checks establish which agent is asking and whether it may have the server and scope that it requests.

When a grant passes, the authorization server issues a short-lived bearer token and no refresh token. Each token carries an audience that only the MCP server named in `resource` accepts.